The Claude Cookbooks, the code and guides in the GitHub repository anthropics/claude-cookbooks, name a Claude API key as what a developer needs to make the most of the examples. Python is the language in which the code examples are primarily written. The concepts behind them are not tied to Python, however: they can be adapted to any programming language that supports interaction with the Claude API.